An endpoint manager at a mining operation has installed Claude Desktop on third-party (3P) on laptops in an air-gapped network and is wondering how they will ever get new versions. The app can't update itself there, because it cannot reach the update feed from an air-gapped network.

For an offline deployment of Claude Desktop on 3P, she should set `disableAutoUpdates` to `true`. Updating then becomes her job: when a new offline installer is available, she downloads it on a connected machine and distributes it to the fleet through her MDM (mobile device management) system. Each new version reaches the laptops as a new offline installer pushed out that way.